**The demand-letters folder in the Litigation Counsel plugin**

The Litigation Counsel plugin (`litigation-legal`) in Anthropic's claude-for-legal GitHub repository supports in-house counsel who manage a portfolio of matters, the disputes that the plugin records in a log. Pre-litigation demand work has its own home in the plugin, a folder named `demand-letters/`. It holds the work product for every demand letter the counsel sends. The folder's README names five kinds: payment demands, breach/cure notices, cease-and-desist letters, employment separation demands and preservation demands.

This folder is kept apart from `matters/`, where tracked matters live, and the README gives three reasons.

The first concerns scale. Some demand letters never rise to a tracked matter. A small-dollar payment demand or a routine collection does not need a row in the matter log.

Uniformity is the second reason. Every demand letter has the same workflow shape, which the README writes as intake → draft → send → checklist. A preservation demand and a payment demand pass through the same four stages, and the shape holds whether or not the letter later becomes a matter.

The third reason covers the letters that do become matters. In that case the matter's `matter.md` file cross-links back to the `demand-letters/` folder, so the drafting history stays with the letter.